**Connecting to an arm64 or musl Linux host without `downloads.claude.ai`**

A Linux server may be x64 or arm64, and it may be built on glibc or on musl. Any of these can be set up as the host of a Claude Desktop SSH remote session without reaching `downloads.claude.ai`. What makes this possible is the offline installer for Claude Desktop on third-party (3P), which ships the remote server and the Claude Code engine for those Linux variants. Its coverage does not extend to hosts that run macOS or Windows.